**How does the MCP Registry know a crate is mine?**

It looks in the crate's README for the string `mcp-name: $SERVER_NAME`. The README it checks is the version rendered to HTML and served by crates.io's static CDN. The `$SERVER_NAME` portion must match the server name in your `server.json`, the file describing your MCP server.

If `server.json` contains `"name": "io.github.username/widget-mcp"`, the README should include:

```markdown
- MCP Registry name: `mcp-name: io.github.username/widget-mcp`
```

The token has to be visible text, because crates.io strips HTML comments during rendering. This check applies to packages with `"registryType": "cargo"`. The MCP Registry is currently in preview.